Shell commands used to fail whenever a robotics team opened Code sessions over SSH on its Ubuntu 24.04 build server. After an update they worked, and the team lead assumed the organization's network and folder limits were still in force.

They were not. In third-party (3P) deployments, Claude Desktop v4.16336.0 (2026-11-03) changed Code sessions on Linux hosts where AppArmor stops the sandbox, with Ubuntu 24.04 over SSH as one example. Shell commands that had failed there now run unsandboxed. As a result, `coworkEgressAllowedHosts` and `allowedWorkspaceFolders` don't limit those commands.

To get the sandbox back, the server's administrator adds an AppArmor profile for bubblewrap on the host itself. Until that profile is in place, the lead should treat shell commands on that server as unrestricted by those two settings.